When a developer wants Claude Code to work on a project stored in GitHub without using the developer's own machine to run it, the work can move to cloud infrastructure. Claude Code then takes its code from the GitHub repository and carries out the task remotely. A session that runs this way is called a cloud session, as opposed to a local one.